**Q: New memory or legacy memory: how do I tell which one my Claude account has?**

Look at Claude's Settings, where the location or wording of the memory option gives the answer.

- **New memory experience:** you see Settings > Memory, or, in the updated Settings layout, a "Generate memory from chats" setting in Settings > Your Claude.
- **Legacy memory experience:** you see Memory in Settings > Capabilities, or, in the updated Settings layout, a "Generate memory from chat history" setting.

The two labels in the updated layout are easy to confuse: "from chats" is new, while "from chat history" is legacy. The new experience is available on all plans, and only a small number of users still have the legacy one.